**`putAdditionalProperty` on vault metadata (Anthropic Java SDK)**

`putAdditionalProperty(key, value)` adds one metadata entry when a Java program builds `VaultCreateParams.Metadata` for a Claude Managed Agents vault, the beta object that stores MCP server credentials. The key is a plain string. The value is wrapped with `JsonValue.from(...)`, imported from `com.anthropic.core.JsonValue`. A key such as `external_user_id` with the value `usr_abc123` connects the vault to a user ID kept in the developer's own system.

```java
import com.anthropic.core.JsonValue;

var metadata = VaultCreateParams.Metadata.builder()
    .putAdditionalProperty("external_user_id", JsonValue.from("usr_abc123"))
    .build();
```